**Automated vulnerability remediation and secure alternative suggestions**

Automated vulnerability remediation and secure alternative suggestions are two related practices in Anthropic's guide "Scaling agentic coding across your organization". Both have Claude Code go beyond identifying a security issue and propose a specific fix, and the second requires the alternatives to be tested. The guide wants "This SQL query is vulnerable to injection—here's the parameterized version" to become part of Claude Code's standard response pattern. Likewise, "This cookie handling is insecure" should come with "Use httpOnly and secure flags with SameSite=Strict configuration."